A bridge engineering firm keeps a ten-year history for every project, including who changed what in its tools. The developer of its records portal planned to look up old Claude events on demand and store nothing.

That plan works only within the retention window. Compliance API Activity Feed records are kept for 6 years, and Anthropic controls that period. Local session transcripts, meaning transcripts of sessions on users' machines, also default to 6 years; a finite custom conversation retention period or HIPAA readiness (30 days) changes that figure.

When a legal-hold or audit horizon for activity metadata or local session transcripts runs past 6 years, the approach is export-and-archive: write Activity Feed pages and local session transcripts to your own archive as you ingest them. For the firm's ten-year history, the job that reads `GET /v1/compliance/activities` copies each page into the firm's storage on arrival.